**Is there an API that shows which Claude chat projects people in my company are actually using?**

Yes. The Claude API has a Get Chat Project Usage endpoint, `GET /v1/organizations/analytics/apps/chat/projects`. It returns activity metrics for each chat project in your organization for a given day. Rows are sorted by project ID, and results are paged with a cursor.

Two conditions apply: the organization must be on a Claude Enterprise plan, and the API key you call it with must have the `read:analytics` scope.

```bash
curl https://api.anthropic.com/v1/organizations/analytics/apps/chat/projects \
    -H 'anthropic-version: 2026-10-21' \
    -H "Authorization: Bearer $ANTHROPIC_API_KEY"
```